**Routes into intent.md**

`intent.md`, the Markdown proto-spec that opens development in Anthropic's AI-native SDLC playbook, can enter through different routes. A person has an idea, a ticket is filed, or an alert surfaces an incident (covered in Stage 6: Maintain). The origin does not change the steps that follow. For an event trigger and for a person alike, the product owner reviews and corrects the agent-written `intent.md` before it is committed.